**Does Claude only get one shot at running code per request?**

I assumed the code execution tool on the Anthropic API means Claude writes one script, runs it, and hands me raw output. My analysis needs several passes, so would I have to chain requests?

Not necessarily. With the code execution tool, Claude can execute code multiple times in a single conversation, and even within a single response, building its analysis up iteratively. Each execution cycle includes the code that was run and the results it produced. You also get more than raw output: those results are captured and interpreted by Claude when it composes the final response, so a multi-step analysis can come back from one request.